**I switched to `client.beta()` in Java. Is that enough to activate a beta feature?**

*I figured calling the beta namespace turns everything on.*

That's one of two steps. In the Anthropic Java SDK, `client.beta()` gives access to most beta API features, but each feature also needs its own beta header, added with `.addBeta()` on the message parameters builder. Here both steps are applied, using the context editing header as the example:

```java
BetaMessage message = client.beta().messages().create(
    MessageCreateParams.builder()
        .model(Model.CLAUDE_OPUS_5_6)
        .maxTokens(1024L)
        .addBeta(AnthropicBeta.CONTEXT_MANAGEMENT_2025_06_27)
        .addUserMessage("Hello, Claude")
        .build());
```

The `MessageCreateParams` here comes from `com.anthropic.models.beta.messages`. Keep in mind what beta means on the Claude API: these features are offered before general release so that new functionality can be tested and early feedback collected.